A cell biologist runs flawless experiments and replicates everything three times, yet she feels her papers barely move her field. She wonders whether better technique is the answer or whether she is missing something earlier in the process.

The scientific-problem-selection skill, part of the Bio-Research plugin in Anthropic's knowledge-work-plugins GitHub repository, points to the earlier step. Its central insight is written as "Problem Choice >> Execution Quality", meaning that the choice of problem matters far more than how well the work is carried out. The skill's reasoning is that even brilliant execution of a mediocre problem yields incremental impact, while good execution of an important problem yields substantial impact. To examine her choice, she can use one of the skill's three entry points: pitch an idea for a new project, share a problem in a current project, or ask a strategic question.